**Service accounts need an admin credential and agents need a workspace one. Does that force two Terraform projects?**

Not when the workspace already exists. With the beta Anthropic provider on the Claude API, add a second provider block with an alias, the organization ID and the organization-level profile:

```hcl
provider "anthropic" {
  organization_id = var.organization_id
}

provider "anthropic" {
  alias           = "admin"
  organization_id = var.organization_id
  profile         = "admin"
}
```

Set `provider = anthropic.admin` on every organization resource and data source. Here `admin` is the profile created by `ant auth login --profile admin --scope org:admin --base-url https://api.anthropic.com`. At a terminal, the block without an alias uses the active profile, which must be the workspace login. The admin login activates `admin`, so switch back with `ant profile activate <profile>`.